**An Owner's laptop was stolen while signed in to claude.ai. I planned to audit each MCP tunnel by hand and then start the compromise procedure. Is that double work?**

Yes. On a Claude Enterprise research preview tunnel whose page says "Use connect tokens for this tunnel" or shows a **Beta token**, a possibly exposed Owner's account is handled like an exposed cluster or host. An Owner first revokes each active Tunnels API key, using **Manage keys** under **Tunnels API** on the **Tunnels** page. Then you respond to a compromised MCP tunnel, and that procedure includes the check of each tunnel.

One caution applies to older installs: if a tunnel to be checked is on a release before 3.0.0, ask your Anthropic account team for the check, and revoke no certificate until then.